**Q: I do most of my analysis in pandas and scikit-learn. If I hand a task to a Claude Code cloud session, do I have to install my whole Python stack first?**

No, the common Python tools are already there. A Claude Code cloud session, the kind you start at claude.ai/code or with `claude --cloud`, comes with Python 3.x pre-installed. For managing packages it has pip, poetry, and uv. For formatting, type checking, linting, and testing it has black, mypy, ruff, and pytest. Data packages such as pandas, SciPy, matplotlib, and scikit-learn are included too.

If your project needs a package that isn't pre-installed, add it with the cloud environment's setup script, which runs before Claude starts working. Cloud sessions are available on Pro, Max, Ultra, and Team plans, and for Enterprise users whose seat includes Claude Code.